**Glossary: Five Terms for Enabling Agent Skills on Claude Platform**

**Agent Skill.** A modular capability that packages instructions, metadata and optional resources such as scripts or templates. Claude draws on it automatically when a request calls for it. Skills are not tied to a model family, and every Claude model can use them.

**`container.skills`.** The list in a Messages API request that says which Skills to load. Each entry identifies one Skill by a pair of values, `type` and `skill_id`. With placeholders for those values, the fragment looks like this:

```json
{
  "container": {
    "skills": [
      { "type": "<skill type>", "skill_id": "<skill id>" }
    ]
  }
}
```

**Code execution tool.** A tool that must accompany `container.skills` in the same Messages API request. The container in which the Skills run belongs to this tool, so listing Skills is only half of the setup and adding the tool is the other half.

**The agent's `skills` array.** The Managed Agents counterpart to `container.skills`. Skills placed in this array are attached to the agent. Managed Agents also has a second route: mount a GitHub repository on the session and load the Skills from that repository.

**Available.** The status that Agent Skills hold in both the Messages API and Managed Agents on three platforms: the Claude API, Claude Platform on AWS, and Claude Models on Google Cloud (Anthropic managed). On any of the three, a team can pick either API and any model and still use Skills.